**Q: We push site changes all the time, and I worry someone will block a crawler by accident. What does the daily report in Atlan's AEO Skills plugin look for?**

The `daily-ai-visibility-report` skill in Atlan's Claude marketplace plugin "AEO Skills: AI Visibility Audit and Reports" rechecks your watched pages for three problems: blocked AI crawlers, noindex tags and weak answers. It then says what changed and names one thing to improve. The watchlist of pages is created by another skill in the same plugin, `ai-visibility-setup`. The daily skill is meant for requests such as a daily AEO (answer engine optimization) or AI visibility report.